Most questions to a community theatre's lighting-cue assistant are quick, but planning a full scene needs deeper reasoning. The developer has begun writing a second send function just to change one request setting for those turns.

One method is enough in the `ConversationManager` multi-turn pattern for the Anthropic Python SDK, a class the application defines to hold chat history. Its `send` method forwards extra keyword arguments to `client.messages.create` through `**kwargs`, and it uses a `max_tokens` of 16000 when none is given.

```python
def send(self, user_message: str, **kwargs) -> str:
    self.messages.append({"role": "user", "content": user_message})
    response = self.client.messages.create(
        model=self.model,
        max_tokens=kwargs.get("max_tokens", 16000),
        system=self.system,
        messages=self.messages,
        **kwargs
    )
    ...
```

With `claude-opus-5-6` as the model, `conversation.send("Plan the storm scene.", output_config={"effort": "high"})` raises the effort, which controls thinking depth, for that one request.